**Design note: one thinking layer for older and newer Claude models**

Our service calls several generations of Claude models, and we want as little thinking-specific code as possible. Two modes matter. Adaptive thinking, paired with effort, is the destination for requests that currently set a budget. Extended thinking (type `"enabled"` with `budget_tokens`) is deprecated and serves earlier models where adaptive thinking isn't offered.

**Shared response path.** We write one handler for both modes. Thinking blocks, display, streaming, and billing under extended thinking obey the same rules as under adaptive thinking.

**Why the extended path stays.** Claude Sonnet 4.5, Claude Opus 4.1, Claude Opus 4, and Claude Sonnet 4 have extended thinking only, on the platforms that still serve them. As long as we route traffic to any of these, the request builder must be able to send a budget.

**Platform reach.** Extended thinking is stable on the Claude API, Amazon Bedrock with `bedrock-runtime` included, Claude Platform on AWS, Claude Models on Google Cloud in its Anthropic managed and Google managed forms, and Microsoft Foundry.

**One budget per conversation.** A new `budget_tokens` value causes cached messages to miss in prompt caching, and cached tools and system prompts can miss too. In a Claude Sonnet 4.6 conversation with a breakpoint in the first message, two requests at 4,000 wrote and then read 1,370, while a third at 8,000 read 0 and rewrote 1,370. We fix the budget when a conversation starts.